Devon runs Linux kiosks and has scripts that move the mouse with xdotool. He wants Claude to use that same plumbing and needs to know where to plug it in.

He writes a driver for the beta computer toolset (`computer_toolset_20260801`) in the Anthropic TypeScript SDK. The base class, the options type and the call-context type all come from `@anthropic-ai/sdk/helpers/beta/toolsets`. The constructor passes its options to `super(options)`, and each supported tool is an overridden method. `Backend` stands for his own code, which can be anything that reaches the desktop: xdotool, a VNC client or a remote-desktop API.

```ts
import {
  BetaAbstractComputerToolset20260801,
  type BetaComputerToolsetOptions,
  type BetaToolsetCallContext,
} from '@anthropic-ai/sdk/helpers/beta/toolsets';
import type { BetaComputerLeftClickInput } from '@anthropic-ai/sdk/resources/beta';

export class MyDesktop extends BetaAbstractComputerToolset20260801 {
  protected backend: Backend;

  constructor(backend: Backend, options: BetaComputerToolsetOptions) {
    super(options);
    this.backend = backend;
  }

  protected override async left_click(ctx: BetaToolsetCallContext, input: BetaComputerLeftClickInput) {
    await this.backend.click(input.coordinate, input.text);
  }
}
```

This sketch passes coordinates through unchanged. A real driver scales them from screenshot pixels to display pixels.